**Ordering setup so that the first Claude request is traced**

Getting an OpenTelemetry span for a particular Anthropic SDK call depends on one step having happened earlier in the program. Decide which call is the earliest one you want traced, then complete your OpenTelemetry registration before it runs. The thing to register is the tracer provider, the object that makes spans and delivers them to your exporter, and the SDK uses whichever one your application has registered.